A strategy consultant's draft says that online sales, at $18bn, make up 28% of a $65bn market. His manager asks where the 28% came from, and he realizes he copied it without testing it.

The test is one division. Anthropic's Pitch Agent plugin, published in the GitHub repository anthropics/financial-services, has a pitch-deck skill whose Calculation Verification Reference defines market share as a segment's size relative to the whole market, expressed as a percentage:

```
Market Share = (Segment Size ÷ Total Market Size) × 100
```

The reference works through an $18bn online segment in a $65bn total market:

```
Verify: 18 ÷ 65 = 0.277 = 27.7% ≈ 28% ✓
```

The computed share is 27.7%, which rounds to the stated 28%, so the consultant can keep the figure and explain how it arises.